**What happens on the request after I enable `"drop_block"`?**

*Before shipping this for Claude Opus 5.5, I'd like to know what the Claude API does with a history that currently returns the "bound to a different conversation" 400.*

With `thinking.block_binding.prefix_mismatch_behavior` set to `"drop_block"` and the beta header `anthropic-beta: thinking-binding-controls-2026-08-01`, the API discards the invalid thinking blocks and the next request succeeds. Its `input_transformations` array lists every block that was dropped.

Suppose your code made one change that invalidated thinking blocks 1 and 2. The next request drops both, and Claude produces block 3. The following request drops 1 and 2 again, keeps 3, and adds 4. Thinking produced after the change survives on later requests. Expect trade-offs, though: dropping thinking can cost more and can affect output quality and latency.